Marisol, an associate on a sell-side research team, has valued a company three different ways and wants readers to see all three price ranges in one picture. She is deciding whether that picture can be cut to save time.

If she works with the initiating-coverage skill, it stays. The skill belongs to the equity-research plugin in Anthropic's financial-services GitHub repository, and its Task 4 (Chart Generation) marks the Valuation Football Field as a mandatory chart. A football field shows each valuation method's price range as a horizontal bar. The skill fixes both the title and the filename. The title reads "Figure 32 - Valuation Football Field", and the file is saved as `chart_32_valuation_football_field.png`. The valuation ranges come from Task 3, which must be complete before Task 4 starts.